**Q: I already work with `server.json`. Will the MCP Server Card be a totally separate format to learn?**

That is not the intent. The charter of the MCP Server Card Working Group says the Server Card format should stay as close as possible to a subset of `server.json`. To keep the two from diverging, the Server Card group is required to coordinate with the Registry Working Group, which it lists as a related group and which owns the general-purpose Model Context Protocol server registry or catalog. Note the wording: "as close as possible" to a subset is a design goal for the format, and it does not promise an exact match.